Between requests, an interactive-fiction game built on Claude Opus 5.5 saves only the story text of each reply and throws the rest away. When the game rebuilds the conversation from those saved scenes, some requests fail.

The discarded parts include thinking blocks, the portions of an assistant turn that hold the model's thinking. Claude Opus 5.5 is a model with preserved thinking, and on such models dropping those blocks can fail the request or cost more output tokens. The game should store every assistant turn whole and send it back to the Claude API exactly as it arrived, while showing players only the story.

Server-side compaction, which summarizes long histories, adds an exception. Turns that the game keeps after the summary follow separate rules for when their thinking is sent back and when it is removed, and a request there can still fail.